A screenwriting aid prints Claude's dialogue suggestions live and glues the fragments into a `String` as they pass. That string has the words but nothing else, and the Rust developer now wants to show writers how many tokens each suggestion took.

The Anthropic Rust SDK, in beta, can assemble the complete message during a stream. `accumulate()` goes after `create_stream()` and before `.await`. Then `stream.final_message().await?` returns the finished message, including fields such as `message.usage.output_tokens`:

```rust
let mut stream = client.messages().create_stream(params).accumulate().await?;
while let Some(event) = stream.try_next().await? {
    if let Some(text) = event.text_delta() {
        print!("{text}");
    }
}
let message = stream.final_message().await?;
println!("\n{} output tokens", message.usage.output_tokens);
```

Reading the events is optional. A background task that shows nothing live can skip the loop and call `final_message()` right after the first line.